**Four Marketplace fields to edit after a tunnel restart**

Four settings in Zoom Marketplace have to be edited again whenever a locally developed Zoom App gets a new tunnel address. The Home URL and the OAuth Allow List both take `https://xxxxx.ngrok.io`, the Redirect URL takes `https://xxxxx.ngrok.io/auth`, and the Domain Allow List takes the bare `xxxxx.ngrok.io` without a protocol. The cause, as the Debugging Guide in the Zoom plugin for Claude explains, is a limitation of ngrok's free tier: its URLs are different after every restart.